**Pre-merge checklist for Ruby code that uses Claude Managed Agents**

Run through these items on any pull request that touches `client.beta.agents`, `client.beta.environments` or `client.beta.sessions` in the `anthropic` gem.

- [ ] **No key is hardcoded.** For local development the client is built as `Anthropic::Client.new`, which resolves credentials from the environment. If `Anthropic::Client.new(api_key: "your-api-key")` appears, the author explains why a specific key must be injected, since that is the only reason to use it.

- [ ] **Each plane has the right owner.** The control plane is the creating and updating of agents and environments, and the recommended owner is the `ant` CLI: definitions live in version-controlled files and `ant apply` syncs them. The data plane is the starting of sessions with a stored agent ID, and that is the job of the application's Ruby code.

- [ ] **The system prompt keyword ends in an underscore.** Look for `system_:`, as in `system_: "You are a helpful coding assistant."`. The SDK spells it that way so as not to shadow `Kernel#system`.

- [ ] **A typed agent reference is complete.** When the session's `agent` parameter is a typed hash, it carries `type`, `id` and `version`:

```ruby
agent: {type: "agent", id: agent.id, version: agent.version}
```

- [ ] **Network access is set inside `config`.** A cloud environment takes its network rules from `config.networking`. The following selects limited networking while allowing package managers and MCP servers, and the reviewer confirms that the work calls for both:

```ruby
config: {
  type: "cloud",
  networking: {type: "limited", allow_package_managers: true, allow_mcp_servers: true}
}
```